**Q: Can I control which models show up in Claude Code's `/model` list? We use Vertex model ids and want our own labels and order.**

Use the `modelPicker` setting, which Claude Code 2.1.243 added on August 25, 2026. It curates the `/model` picker, the menu for choosing a model, with an ordered and labeled list of models. Any id spelling is accepted, including Vertex and Bedrock ids, so your Vertex ids can go in as they are.

The list can work in two ways. It can be appended to the built-in lineup, which keeps the standard entries and adds yours, or it can replace the built-in lineup so that the picker shows your list in its place.